**Cube Solver, a plugin in the Claude marketplace**

Cube Solver is a plugin listed in the Claude marketplace at claude.com/marketplace/plugins/cube-solver. It addresses the problem of a 3x3 puzzle cube, the turning toy with six colors, that has been mixed up and needs to be solved.

According to the listing, the user describes the cube to Claude either by sending photos of its six sides or by typing the colors. Claude then produces a sheet of instructions. Each turn on the sheet is a numbered picture with an arrow, and the sheet also shows how the front of the cube has to look after every five turns.

Two components come with the plugin. The first is a connector called "Pagespool for Dikcube", which connects to api.pagespool.com. The second is a skill named cube-solver, whose description states the situation it is meant for: someone has a mixed-up 3x3 puzzle cube and wants to get it solved.

That description names three starting points. Photos of the sides and typed-out colors match the two inputs in the listing's summary. The third is the sequence of turns that mixed the cube, which appears in the skill's description but not in the summary. The listing offers the plugin through an "Add to Claude" link.